The code `"333334"`, accompanied by a `statementHandle`, a `statementStatusUrl` and a message such as "Asynchronous execution in progress.", marks the body of a `202` response from the Snowflake SQL API v2. Error details for a failed statement are read from `code`, `sqlState` and `message`, in the usual envelope but with no `data` and possibly no `resultSetMetaData`. The snowflake-api skill's reference in Anthropic's claude-tag-plugins repository gives that second shape as the `422` response.